A music festival is over, and the developer of its ticketing app wants to retire the schedule assistant built for the event and note in the operations log when that happened. So far the plan was to rename it "OLD - do not use". Claude Managed Agents has an archive operation for agents. In the Ruby SDK it sits under `client.beta.agents` and takes the agent ID as its argument:

```ruby
archived = client.beta.agents.archive(agent.id)
puts "Archived at: #{archived.archived_at.iso8601}"
```

The ID is the one that `client.beta.agents.create` returned when the assistant was first set up, which the app stored for starting sessions. The call returns an object with an `archived_at` timestamp. Calling `.iso8601` on it gives the developer a formatted string to write into the log.